When the person who created a Claude Enterprise organization's sign-out credential moves to another role or departs, scripts that depend on the credential can still sign members out. Neither event stops the key from working. This applies to an Admin API key with the `write:members` scope, the scope required by the beta endpoint `POST /v1/organizations/users/{user_id}/sign_out`.